Debugging client-side fallback, the beta Claude SDK middleware that retries refusals on listed models, comes down to three checks:

- **Response:** `model` and the `fallback` blocks show which models ran.
- **Usage:** `usage.fallback_credit` shows whether the credit applied. Read it on a non-streaming response.
- **Logging:** SDK middleware registered after the fallback middleware sees every request, so it can log each attempt.

The order of registration matters for the third check.